Effort parameter support on Claude Platform, by model family (effort sets how many tokens Claude spends responding):

- Fable: `claude-fable-5-2`, `claude-fable-5-1`, `claude-fable-5`
- Mythos: `claude-mythos-5-2`, `claude-mythos-5-1`, `claude-mythos-5`, `claude-mythos-preview`
- Opus: `claude-opus-5-6`, `claude-opus-5-5`, `claude-opus-5`, `claude-opus-4-8`, `claude-opus-4-7`, `claude-opus-4-6`, `claude-opus-4-5-20251101`
- Sonnet: `claude-sonnet-5-6`, `claude-sonnet-5-5`, `claude-sonnet-5`, `claude-sonnet-4-6`
- Haiku: `claude-haiku-5-5`

Opus has the most entries with seven, and Haiku has a single one.